Storage for a Claude workspace can be run by Anthropic instead of living in a bucket you own, which is what Enterprise Frontier Safeguards (EFS, in beta) would require. That arrangement is Anthropic-managed storage. Models with a 30-day data retention requirement start there by default, and in the Claude Console the corresponding card is titled **Anthropic managed**.